The ZDR workspace of a platform on the Claude API doesn't take every request from an approved end customer. ZDR stands for zero data retention, and an end customer is a customer of the platform, here one that Anthropic approved after an application. If that end customer serves Claude to customers of their own, just their internal use belongs in the ZDR workspace. The platform keeps all of their other requests in the workspace with 30-day retention.